**Q: Our team reports weekly, monthly and quarterly. Does Anthropic's marketing plugin treat those differently, or is it one generic report?**

It treats them differently. The performance-report skill in the marketing plugin, found in the GitHub repository anthropics/knowledge-work-plugins and invoked as `/performance-report`, has a separate template for each of three cadences. The weekly marketing report is a quick-scan format meant for team standups. The monthly marketing report is the standard report for stakeholders. The quarterly template is a Quarterly Business Review (QBR), a strategic review written for leadership. The templates also grow in length with the period they cover: four parts for weekly, seven for monthly and eight for the QBR.